**Quick way to see every sandbox pod and the node it's on? Self-hosted Claude Managed Agents on Kubernetes.**

Filter the `cma` namespace by the role label and ask for wide output:

```bash
kubectl -n cma get pods -l anthropic.com/role=sandbox -o wide
```

The command has two uses when you stop a sandbox by hand. Run it first to spot the pods that show `Terminating` and the nodes they're on. Run it again after you end a pod's processes, to check that the pod no longer shows `Terminating`. On the second look, remember that a new pod can have the same name, so seeing the name again doesn't prove that the old pod survived.